`usage.output_tokens`, read from the final message, gives the number of output tokens in a streamed Claude API response. In the Python SDK the final message comes from `stream.get_final_message()`, called on the stream that `client.messages.stream()` opens. The SDK has assembled the usage by then, so the count is a plain attribute lookup.

```python
with client.messages.stream(
    model="claude-opus-5-6",
    max_tokens=64000,
    messages=[{"role": "user", "content": "Hello"}]
) as stream:
    final_message = stream.get_final_message()
    print(f"Tokens used: {final_message.usage.output_tokens}")
```